**Am I right that `sources.reply_mode` comes back as `default` if I turn on `include_inherited` and no reply mode is stored? This is the Claude Tag Slack workspaces data source in Terraform.**

Yes. In the Anthropic Terraform provider's `anthropic_beta_claude_tag_slack_workspaces` data source, `items.sources.reply_mode` names the settings level that `reply_mode` comes from. That level is the channel when the channel stores one. With `include_inherited=true` and no stored mode, it is `default`.

```hcl
data "anthropic_beta_claude_tag_slack_workspaces" "all" {
  include_inherited = true
}
```

The reply mode describes how Claude takes part in a channel. Only a channel stores one, and no settings level passes one on, so `items.settings.reply_mode` is always null on a workspace.